After Tomasz added a fourth website to his inventory app in Claude, the whole panel vanished. A message from Claude appeared where the interface used to be, even though the first three sites had worked.

Tomasz runs an MCP App through a custom connector, which is a connector that a user adds to Claude by URL. Claude runs its own check on the origins such an app declares in `frameDomains` for the sites it embeds. When the origins fail that check, the view (one rendered instance of the app's UI) doesn't open, and Claude shows a message in its place. One refused origin is enough to stop the entire view.

The fix is to delete the refused origin from `frameDomains`. This applies where embedded sites work for custom connectors: a limited set of organizations, and not every conversation.